Deciding per request whether traffic belongs in the zero data retention (ZDR) workspace or the 30-day retention workspace is the job of any workload that serves several customer groups, and your eligibility results drive that decision. Review which resources are workspace-scoped beforehand, because some in the previous workspace become unreachable after a switch. With Claude Platform on AWS or Claude Models on Google Cloud (Anthropic managed), the request itself names the workspace. With the Claude API, the mechanism is one credential per workspace, such as a service account's federated token.